**What does Claude actually hand back after a Luminance or Kira batch in the corporate-legal plugin?**

The ai-tool-handoff skill, part of the corporate-legal plugin in Anthropic's claude-for-legal repository, produces an "AI Tool Handoff Summary" for each document category. The template opens with three header fields: the tool used (Luminance or Kira), the number of documents processed, and the extraction targets, meaning the clause types the tool was asked to find. A QA section comes next, and a Results section follows it. The top of the template reads:

```markdown
## AI Tool Handoff Summary — [Category]

**Tool:** [Luminance / Kira]
**Documents processed:** [N]
**Extraction targets:** [clause types]
```